Unstructured Transform is a plugin listed in the Claude marketplace on claude.com. It turns real-world documents into clean, structured, AI-ready data, and its tagline on the listing is "Turn any document into AI-ready structured data." Using the plugin requires a free Unstructured account. Documentation for Unstructured Transform is published at docs.unstructured.io/transform.